After an afternoon of trimming a request down to only `model`, `max_tokens` and one message, the developer of a code-review bot still gets a 400 from Mythos 5.1 on the Claude API. The error message reads: "In order to access this model, your organization or workspace must have data retention enabled."

Nothing in the payload is wrong. Fable 5/5.1/5.2 and Mythos 5/5.1/5.2 require 30-day data retention. When the organization or workspace is set to zero data retention (ZDR), or to any period shorter than 30 days, all requests to these models return `400 invalid_request_error`, however valid the body is.

The place to look first is the retention configuration of the organization and the workspace, before any debugging of the request. Using these models with ZDR is possible only if Anthropic expressly authorizes it.